Ending up in the wrong Anthropic organization is possible because a Claude Console link uses the browser's current sign-in. For Claude Models on Google Cloud (Anthropic managed), start instead at Claude Platform in the Google Cloud console, pick the project, choose **Anthropic managed**, then click **Open Claude Console**. To confirm, open **Settings** > **Organization** and look for your project's number (the ID doesn't count). If there's no row for it, you're likely elsewhere. The row is labeled **Google Cloud project number**.